**Reasoning on nearly every reply**

The maker of a spreadsheet auditing add-on uses Claude Fable 5.2 (`claude-fable-5-2`) through the Claude API. She had heard that Claude decides case by case whether to reason first, but her logs show reasoning before almost every reply, and she wants to know if something is misconfigured.

Her requests run at `high` effort, which explains the pattern. Claude Fable 5.2 thinks before almost every reply at `high` effort and higher. Effort sets how many tokens Claude spends on the whole response, including how often and how deeply it thinks. Thinking is the work that Claude does before answering.

Adaptive thinking lets Claude determine for each request whether to think, and at these effort levels Claude Fable 5.2 nearly always does. She should plan for thinking on most replies, while still handling an occasional turn that has none.